Owen's small game studio renders scenes as red, green and blue pixels, and he wants to show them live as his camera feed in a Zoom session from a Windows build. The Zoom Video SDK expects YUV420 (I420) in the YUV color space, not RGB, so he needs the arithmetic to get from one to the other.

The `RGBToYUV420` function in the Zoom plugin's Windows Send Raw Video example (anthropics/knowledge-work-plugins) supplies it with BT.601 formulas in integer form. Each one weights R, G and B, adds 128, shifts right by 8 bits, and then adds an offset: 16 for Y (brightness) and 128 for U and V (color).

```cpp
int Y = ((66 * R + 129 * G + 25 * B + 128) >> 8) + 16;
int U = ((-38 * R - 74 * G + 112 * B + 128) >> 8) + 128;
int V = ((112 * R - 94 * G - 18 * B + 128) >> 8) + 128;
```

The results are cast to `char` and stored in the three plane buffers.